`new AsyncLocalStorageContextManager()` creates the OpenTelemetry context manager that lets Anthropic TypeScript SDK spans nest under an application's spans. The class is imported from `@opentelemetry/context-async-hooks`, and the instance is registered globally by passing it to `context.setGlobalContextManager`, where `context` comes from `@opentelemetry/api`. This registration is separate from those of the tracer provider and the propagator.

```typescript
import { context } from "@opentelemetry/api";
import { AsyncLocalStorageContextManager } from "@opentelemetry/context-async-hooks";

context.setGlobalContextManager(new AsyncLocalStorageContextManager());
```